**Q: I want my Anthropic Python client to use a tracer provider I built myself and also record content on its spans. I wrote `open_telemetry={"tracer_provider": provider, "content_mode": "content"}`. Is that right?**

Almost, but `content_mode` is at the wrong level. In the Anthropic Python SDK's `open_telemetry` dict, `tracer_provider` is a top-level key, while `content_mode` is nested one level down, under `traces`. The first names the specific OpenTelemetry tracer provider that the client should use. The second, set to `"content"`, makes the client record content on its spans. Here is the corrected version, with your own provider in `provider`:

```python
from anthropic import Anthropic

client = Anthropic(
    open_telemetry={"tracer_provider": provider, "traces": {"content_mode": "content"}}
)
```